**I'm new to this. If one of our customers wants their own encryption key with Enterprise Frontier Safeguards, who creates it, and who tells Anthropic about it?**

The work is split between you and the customer. On Claude Platform, with Enterprise Frontier Safeguards (EFS), the customer creates a new key inside their own cloud account. That can be AWS KMS, Google Cloud KMS, or Azure Key Vault. They then send the key's details to you, the platform company that serves them through Claude.

You register the key with Anthropic, and Anthropic uses it to encrypt certain data at rest. The customer doesn't do the registration. While EFS is in beta, speak with your Anthropic account team before registering a customer's key.